**Once the Anthropic Python SDK turns a failed call into an exception, the response headers are gone, right? I was going to drop down to raw HTTP just to read them.**

They're still available. When the Claude API returns an error response, the SDK raises `APIStatusError`, and that exception carries the details. Its `status_code` attribute holds the HTTP status, while `response` holds the raw `httpx2.Response`, headers included:

```python
import anthropic

client = anthropic.Anthropic()
try:
    client.messages.create(
        max_tokens=1024,
        messages=[{"role": "user", "content": "Hello, Claude"}],
        model="claude-opus-5-6",
    )
except anthropic.APIStatusError as e:
    print(e.status_code)
    print(e.response)
```

Failures to reach the API raise a different class, `APIConnectionError`.